Once chat or file content ages out under an organization's retention policy, no request brings it back. The outcome is the same for content removed by a hard delete, the permanent deletion a caller triggers with a `DELETE` endpoint. Both categories fall outside what the Compliance API includes, which is why exports to an organization's own archive have to happen beforehand.